**Claude Desktop on 3P: supported extensions**

Claude Desktop on third-party (3P) supports three kinds of extension: MCP connectors, skills, and plugins. Control over them belongs to the organization's administrator, who makes two separate decisions. The first is what the organization itself provides to its users. The second is what users are allowed to add on their own. An administrator can, for example, supply a connector and a set of plugins while also limiting which extensions individual users may add.